**The /buddy command in Claude Code**

`/buddy` is the command that starts Buddy, a feature of Anthropic's Claude Code. The claude.com changelog entry announcing Buddy gave the instruction in one line: "To start, type /buddy in Claude Code." The command is a forward slash followed by the word buddy in lowercase:

```
/buddy
```

That same entry said Buddy was available on Pro, Max, and Ultra accounts through January 3.